**Identifying your app in the User-Agent header (Python Agent SDK)**

An application built on the Python Agent SDK can identify itself in the User-Agent header with a string such as `"my-app/1.0.0"`. Starting with SDK 0.2.181, `ClaudeAgentOptions` has a dedicated option for this, named `client_app`. The `CLAUDE_AGENT_SDK_CLIENT_APP` environment variable, set through the `env` option, also identifies an app in that header.

```python
async for message in query(
    prompt="Summarize the changelog",
    options=ClaudeAgentOptions(client_app="my-app/1.0.0"),
):
    print(message)
```